**Hi! I'm learning compaction on the Claude API. How does the API know which of my messages are "old enough" to summarize and which to leave as they are?**

It doesn't decide that. A compaction request (beta, header `compact-2026-09-04`) summarizes every message you put in it, and no parameter marks turns to preserve.

The choice happens in your own code, in a pattern called keep-tail compaction. Pick a cut point in your history. Messages before the cut go into the compaction request. Messages from the cut onward stay out of that request, and you send them later, unchanged, after the returned summary block. In a ten-turn chat where the final three turns must stay verbatim, the compaction request carries turns one to seven and nothing else.